**Sprint tickets: adding Claude Opus 5.6 to an iOS app with App Attest**

App Attest authenticates the app's on-device calls to the Claude API. Tickets 2 to 4 run in order.

**Ticket 1: prerequisites.** Whoever registers the app needs our Apple Developer Team ID and the admin role in our Claude Console organization. Add the Swift package Claude for Foundation Models (github.com/anthropics/ClaudeForFoundationModels). *Risk:* it is a beta, it requires the OS 27 betas, and its APIs might change before the beta ends.

**Ticket 2: Xcode capability.** Under **Signing & Capabilities**, add **App Attest** to the app target.

**Ticket 3: register the app.** At `platform.claude.com/keys/app-integrations`, click **Create app integration**, then enter a name, a workspace, the Team ID and our bundle ID. The workspace selected in the **Workspace** dropdown is billed for the app's usage and can't be changed later. It must not have Anthropic Human Review turned off, since App Attest doesn't work in such a workspace.

**Ticket 4: connect the client ID.** Copy it from the integration's **Overview** tab and pass it to the package:

```swift
.appAttest(clientID: "clid_...")
```

*Acceptance:* verified on a physical device.

**Ticket 5: Simulator builds.** Authenticate these with an API key. Neither the Simulator nor hardware lacking a Secure Enclave can perform App Attest.

**Ticket 6: privacy text.** Claude Opus 5.6 is one of the Covered Models, the group that requires 30-day data retention (Claude Fable 5.2 is another). For each call, Anthropic keeps the response and the request, earlier messages in the request included. Declare this in both the App Store privacy details and the privacy policy.